**My agent exchanged a vault secret for a token earlier in the session. Does archiving the credential wipe that token too?**

**Answer:** It does not. In Claude Managed Agents (beta), archiving or deleting a vault or one of its credentials removes the secret itself from running sessions, with no restart needed. A token the agent already fetched using that secret is a separate thing, and it remains in the sandbox.

Two more limits matter. The removal may not be instant, so allow for a delay. The sessions also keep running after losing the secret, which means you should send each one `user.interrupt` as well. If the key might be exposed, rotate it at the service that issued it.